For grants, the Optimization Function Selection skill in Anthropic's bio-research plugin directs its advice at the Broader Impact section. It asks the applicant to do three things there: explicitly name the evaluation framework (the standard by which the project should be judged, such as basic science or technology), provide the two-axis assessment that goes with that framework, and score the project on each axis with evidence.